**What's inside a `thinking` block from Claude? I assumed it was a verbatim transcript of the reasoning.**

It's never verbatim. In a Messages API response, thinking blocks come ahead of the answer, and each holds either a summary of Claude's reasoning or no text at all. The raw thinking is not returned in readable form.

Every block also carries a `signature`. That value is an encrypted copy of the full thinking, and Claude can pick it up in a later turn. A block with hidden text looks like this:

```json
{"type": "thinking", "thinking": "", "signature": "EosnCkYICxIMMb3LzNrMu..."}
```

To let Claude keep its earlier reasoning, add the whole response to `messages` with these blocks unchanged, even the empty ones.